**Briefing: the Terraform plugin in the Claude plugin marketplace**

Terraform is the name of a plugin listed in the Claude plugin marketplace on claude.com. Its page is at https://claude.com/marketplace/plugins/terraform.

**What it is built around.** The plugin is titled simply Terraform, while its description is about a component called the Terraform MCP Server. MCP stands for Model Context Protocol.

**What the listing claims.** The description is a single sentence: "The Terraform MCP Server provides seamless integration with Terraform ecosystem, enabling advanced automation and interaction capabilities for Infrastructure as Code (IaC) development." That sentence makes three statements. The server integrates with the Terraform ecosystem. The integration enables capabilities of two kinds, automation and interaction. The work that those capabilities serve is IaC development.

**The term IaC.** The listing gives IaC as the short form of Infrastructure as Code, which means defining infrastructure in code.

**Whose words these are.** The adjectives "seamless" and "advanced" belong to the marketplace listing and are its own characterization of the server.

**Installs.** The marketplace page showed an install count of 10,280 for the Terraform plugin.